**`allowedAdminConsoleOrgUUIDs` while a developer is signed in**

`allowedAdminConsoleOrgUUIDs`, a managed setting for Claude Code 2.1.336 or later, makes the computer follow the named organization's Enterprise Admin Console while a developer is signed in. As long as Claude Code uses the connection configured in the console, requests go to that connection and the API key isn't used. If Claude Code doesn't use the console's connection, a key for the Anthropic API stays unused. A key beside an address that's set on the computer still works in that case.